**Q: A colleague told me every tool on the Lawstronaut MCP server is a `list_` tool. True?**

That is mistaken. The Lawstronaut MCP server, a Model Context Protocol server for legal data that the Lawstronaut plugin connects to Claude, does have ten tools starting with `list_`, such as `list_jurisdictions` and `list_documents`. Its Claude marketplace listing names five more. Four of them start with `get_`: `get_document_text`, `get_markdown`, `get_document_with_version` and `get_source_url`. The fifth is `horizon_scan`, the only listed tool that carries neither prefix. Counting both groups, the listing shows fifteen tools.